The quote-build skill in Claude for Manufacturing puts capability flags ahead of any price. Claude carries forward the intake form's `constraint_violations` and checks every tolerance on the geometry estimate against the demonstrated capability recorded in the Plant context. A tolerance tighter than the plant has demonstrated on that process is flagged by name, value and capability on the internal sheet, and appears in the assumptions as a plain statement of what is quoted. The skill warns that pricing first and flagging afterward "is how a plant commits to a tolerance it has never held."